On-call notes at a city transit agency currently say "login broken, ask the identity team." The engineer rewriting them wants a faster way to triage failed logins to the service-alert agents, which run on a self-hosted Claude Managed Agents server with single sign-on. The server log separates the two failures:

| Search the log for | Response | Meaning |
| --- | --- | --- |
| `oidc token` | `401` | The token failed a check, and the line gives the reason. |
| `token holds no role` | `403` | None of the token's groups matches a `roles` entry. |

For a `401`, read the reason in that line first. For a `403` with `token holds no role`, compare the caller's groups with the `roles` list in the issuer entry under `auth.issuers`, which maps groups to `admin`, `developer`, or `user`.